**Q: For the option where users sign in to AWS inside Claude Desktop, where do I create the OIDC client ID that I hand out to devices?**

You don't create one. In-app AWS sign-in for Claude Desktop on 3P (third-party inference) with Amazon Bedrock uses your organization's own AWS IAM Identity Center instance. The app registers an OIDC client with that instance dynamically at runtime, so no client ID is created or distributed.

Devices need no preparation either, and the AWS CLI is not required. Your job is to distribute the four `inferenceBedrockSso*` keys in the managed configuration. In the in-app configuration window, the matching fields are AWS SSO start URL, AWS SSO region, AWS SSO account ID and AWS SSO role name.